**Q: We call Claude through `AnthropicBedrock`, so I assumed the removal of Text Completions in the `anthropic` Python SDK 1.x only affects people on the direct API. Right?**

No, the removal covers `AnthropicBedrock` too. Version 1.x drops `client.completions.create()` (the `/v1/complete` endpoint), the `Completion` types, and the `anthropic.HUMAN_PROMPT` and `anthropic.AI_PROMPT` constants.

Each call has to be ported to `client.messages.create()`. Plan time for this, because it is the one non-mechanical change in the 0.x to 1.x upgrade. The prompt string turns into a `messages` list, `max_tokens_to_sample=` becomes `max_tokens=`, and the reply comes from the text blocks of `message.content` rather than `completion.completion`.